**Q: We run an agent harness on the Claude Messages API. Which patterns might break under preserved thinking?**

Look for anything that rewrites earlier turns mid-conversation: context compaction, injected system reminders, and changing tools mid-session may all need adjustment. Preserved thinking returns an error when the system prompt, tools, or messages before a prior thinking block (Claude's encrypted reasoning) have been modified. It covers all accounts on Claude Fable 5.2 and Claude Mythos 5.2, and accounts created on or after August 31, 2026 (00:00 UTC) on Claude Fable 5.1, Claude Opus 5.5, Claude Sonnet 5.5, and Claude Haiku 5.5.

Compaction (beta) and mid-conversation tool changes (beta) address two of these patterns. Check their availability on Amazon Bedrock, Google Cloud Vertex AI, and Microsoft Foundry.